A plugin manifest that declares `"latest"` as its `version` yields null in the Claude Plugins API response, while `"v1.4.0"` yields `"1.4.0"`. The difference comes from display normalization: after a single initial `v` or `V` is removed, the string must begin with a digit, be 1 to 64 characters, and contain nothing beyond ASCII letters, digits, `.`, `+` and `-`. The field holding the outcome is `manifest_version` on the `PluginVersion` from Create Plugin Version, available to Claude Enterprise organizations but not Claude Console or HIPAA-readiness ones.